Steps of five points separate the score levels used when rating a CLAUDE.md file for quality. A 15-point criterion, meaning Non-Obvious Patterns, Conciseness, Currency or Actionability, has four levels running from 15 down through 10 and 5 to 0. Five levels exist for a 20-point criterion, either Commands/Workflows or Architecture Clarity: 20, 15, 10, 5 and 0. These levels come from the scoring rubric of claude-md-improver, the audit skill in the CLAUDE.md Management plugin.